**Planning a CMEK rollout: is there a step on Anthropic's side?**

*Drafting a project plan for using our own encryption keys with Claude. I had every task assigned to our cloud and platform teams. Does anything depend on Anthropic?*

Yes, add one task near the start. Customer-managed encryption keys (CMEK) are turned on for an organization by its Anthropic account team. Until that has happened, the Claude Console doesn't show the **Encryption keys** section.

Once the account team has turned it on, open the Data retention page and pick **Organization** from the dropdown menu at the top to find the section. Should it still be missing for a particular teammate, the remaining explanation is that their role doesn't include it.